**From a design choice to a Console switch**

Consider two products built on Claude Platform's Linked billing beta. The first lets a sandboxed agent, code its developers don't fully control, call Claude on a customer's behalf. The second has decided that each billed request should carry the access token of the customer being billed. Both products bill with customers' own access tokens, which puts them in the group of apps that turn on **Offline access**.